The `type` field needs checking at two levels when code reads images from the MCP connector (beta, header `mcp-client-2026-11-21`) of the Claude Messages API. In the response, it identifies the `mcp_tool_result` block, which may be preceded by `mcp_tool_listing` blocks recording the tool lists of Model Context Protocol (MCP) servers. Inside that result, it separates an `image` from the `text` block that replaces an omitted image. With `response` from the Anthropic Python SDK's `client.beta.messages.create`:

```python
for block in response.content:
    if block.type == "mcp_tool_result":
        images = [item for item in block.content if item.type == "image"]
```